The message parser in Tomasz's desktop client crashes on some requests. It loops over the message body as though it were always a list, and a short geography question arrived as one plain object.

That input was valid. In the Model Context Protocol (MCP) schema 2026-07-28, a `SamplingMessage` is a message sent to or received from an LLM API, and its `content` field takes either one `SamplingMessageContentBlock` or an array of such blocks. A message with a single block looks like this:

```json
{
  "role": "user",
  "content": {
    "type": "text",
    "text": "What is the capital of France?"
  }
}
```

Tomasz's parser has to check whether `content` is an object or an array and handle both forms. `SamplingMessage` carries a deprecation notice as of protocol version 2026-07-28 (SEP-2577) and stays in the specification for at least twelve months.